A price of $8 per million input tokens and $40 per million output tokens on the Claude API identifies two models: Claude Fable 5.2 and the limited-availability Claude Mythos 5.2. With prompt caching on either one, a million tokens read from the cache cost $0.20, which is 0.025x base input. A million tokens written to the cache cost $10 for the 5-minute cache or $16 for the 1-hour cache. All amounts are in US dollars.